**Register errors out one way and attach complains about an invalid field. Two bugs?**

*Same script, same credentials. Attach says `inference_data_privacy` isn't a valid field.*

It may be a single omission: the beta header. Admin API requests that set up External Storage (customer-owned storage in Enterprise Frontier Safeguards, which is in beta) return an error unless these conditions hold:

1. Your organization has access to Enterprise Frontier Safeguards.
2. The request sends the beta header.
3. If you authenticate with an access token, it has the `org:admin` scope.

Attach and detach react to a missing header in their own way, by reporting that `inference_data_privacy` isn't a valid field. Add the header to every call. If the invalid-field error still appears when you have access and the header is present, contact your Anthropic account team.